`inference_geo` inside an agent's `model` object pins the geography that serves the agent's model requests in Claude Managed Agents. On an agent update (`POST /v1/agents/{id}`), it is replaced along with the `model` object, as is every `model` field other than `effort`. Supplying `model` without `inference_geo` therefore clears the pin.

This body sends `model` and includes the pin so that it remains set:

```json
{"model": {"id": "claude-opus-5-6", "inference_geo": "us"}}
```